Rolling back, for self-hosted Claude Managed Agents, means going from the release that you upgraded to (the new release) back to the one that ran before it (the old release). It is the step for a problem that the upgrade caused and that you can't fix. A failed upgrade is a different case: troubleshoot it before you consider a rollback, since the upgrade may still be possible to complete.